**Availability of Claude Code dynamic workflows**

Dynamic workflows, the Claude Code feature in which Claude writes a JavaScript script to coordinate many subagents, are available on all paid plans and with Anthropic API access. They are also offered on three cloud platforms: Amazon Bedrock, Google Cloud's Agent Platform, and Microsoft Foundry. On the software side, they require Claude Code CLI v2.1.154 or later, which the Python package `claude-agent-sdk` bundles from version 0.2.90.